**Handling every kind of in-session context growth on the Claude API**

A long agent session fills its context window with user messages, reasoning and tool output alike. To shrink all of it at once, the entire conversation in the current window can be replaced with a high-fidelity summary. Exact wording is given up in the process, so a minor or obscure detail might not survive. The Claude API feature that makes this trade is compaction, configured as a `context_management` edit of type `compact_20260112`. It differs from tool-result clearing, which targets only tool results.